**Using a professor's old exams to prepare for the next one**

Old exams written by the same professor are the input for one of the skills in Anthropic's claude-for-legal Law Student Plugin. The skill studies those earlier exams and produces a forecast of the one coming up in that class, meant to guide how study time is weighted rather than to predict the test. A student runs it by naming the class in `/law-student:exam-forecast [class]`.